A volunteer coordinator at an animal shelter prints a stack of foster applications every week, then squints at the handwriting and retypes each one. She would like applicants to type their answers on screen, pick a pet type from a list and tick boxes for availability, but she has no idea how fillable documents are made.

Claude can design and build an interactive PDF form for her. These forms can contain text fields, drop-downs, checkboxes, clickable links and multi-page layouts, and people complete them right in their PDF reader. Claude takes care of the technical side, so the coordinator's part is deciding what she needs to know about each applicant. She describes those questions to Claude, and the static paper document becomes a form that can be filled out digitally.